**We're pinned to `claude-opus-4-6`. Must we upgrade to use schemas?**

*Our other service runs `claude-sonnet-4-6`, so same question there.*

Neither service needs an upgrade, because Claude structured outputs supports both models.

The supported Opus models are `claude-opus-4-5-20251101`, `claude-opus-4-6`, `claude-opus-4-7`, `claude-opus-4-8`, `claude-opus-5`, `claude-opus-5-5`, and `claude-opus-5-6`. The supported Sonnet models are `claude-sonnet-4-6`, `claude-sonnet-5`, `claude-sonnet-5-5`, and `claude-sonnet-5-6`.

Support doesn't mean identical troubleshooting across all of them. Some causes of problems differ on Claude 5.5 and earlier models, such as enum values with different capitalization. On those models, reducing optional parameters is also an added step when a schema is too complex to compile.